**What should page the on-call engineer when Claude refusal fallback stops doing its job?**

Alert on the gap between two counts. First, log every refusal, meaning every Claude API response where a safety classifier declined the request and `stop_reason` is `refusal`. Second, log every response that a fallback model served, meaning the same request was sent to another model and that model answered. The difference between the two counts points to refusals that didn't end in a fallback answer. Error-rate alerts can't replace this, because a refusal comes back with HTTP status 200 and error rates don't include it. The two logs also help you notice quiet failures, such as a drifted shared flag that leaves a request uncovered with no error.